Up to 128k output tokens, a 1M token context window that serves as default and maximum alike, and token counts from the tokenizer that arrived with Claude Opus 4.7: these are the numbers to plan around. Thinking is adaptive and always on, so the lever for its depth is the effort parameter. All of this describes Claude Fable 5.2 (`claude-fable-5-2`) on the Claude API, and it applies equally to Claude Mythos 5.2 (`claude-mythos-5-2`).